# Five mistaken beliefs about self-hosted sandboxes

In Claude Managed Agents, a self-hosted sandbox (beta) moves an agent's tool execution onto infrastructure you control while Anthropic continues to run the agent. A process called the environment worker executes the tool calls. Several assumptions about this setup are wrong.

**"I have to pick a partner provider."** No particular vendor is required. You can build the worker on any sandboxing platform.

**"Running tools myself gives me zero data retention."** Self-hosted sandboxes are not eligible for zero data retention (ZDR). The single exception is self-hosted Managed Agents under Legacy ZDR. A session is a stateful resource, and its transcript remains until you delete it.

**"HIPAA eligibility depends on which Managed Agents feature I use."** It does not vary. Self-hosted sandboxes are not HIPAA eligible, and the same is true of all Managed Agents sub-features. Both this rule and the ZDR rule cover `/v1/agents`, `/v1/sessions`, and `/v1/environments`.

**"Security is entirely one party's job."** Self-hosted sandbox environments operate under a shared responsibility model. Your worker runs each call locally, while tool inputs and outputs still travel to Managed Agents on Anthropic's side so that the model can decide its next step.

**"A prebuilt worker runs on every cloud platform."** Claude Models on Google Cloud (Anthropic managed) offers self-hosted sandboxes in beta for all models, but there the worker is one that you write yourself, and it calls the Environments Work endpoints directly.